**An exploited vulnerability or severe incident in MCP**

When a Maintainer in the Model Context Protocol (MCP) project learns that a vulnerability is being actively exploited, or that a severe incident has occurred, notification cannot wait until the fix is finished. The Maintainer tells a Core or Lead Maintainer at once in the `#security-disclosures` channel on Discord and works on the fix in parallel. Coordination with the Linux Foundation CRA steward falls to the person notified. This mandatory procedure is the EU Cyber Resilience Act (CRA) escalation rule.